Two volunteers at an open-source mapping project each try to list a plugin, and both are blocked. They compare screens and find different GitHub errors.

Both errors come from the push-access check in the developer portal for Anthropic's directory at claude.ai/directory/manage, which confirms that the submitter's connected GitHub account can push to the plugin's repository. Each error has its own fix.

* Aisha sees **GitHub isn’t connected for this Claude organization**. She selects **Connect GitHub** in the message, connects her account, and tries again.
* Lars sees **The connected GitHub account can’t push to this repository**. His account is connected but lacks permission, so he asks an admin of the repository to give his GitHub account write access, then tries again.

A connection counts only in the Claude organization where it was made, so Aisha may see her message even after connecting GitHub in another one.